**Q: Can I get a timestamped record of what our Claude Code hooks let through and what they stopped?**

Yes, once OpenTelemetry events are exported. Hooks are scripts that run before Claude acts and can allow, ask, or block, and with that export in place Claude Code can log their allow and block decisions with a timestamp.

There is one gap to account for. Older builds of Claude Code leave no record when a managed hook, meaning one defined in managed settings owned by the platform or IT admin, refuses a direct tool call. On those builds, a missing block entry does not prove that the hook never refused anything.